Faculty turn to Claude for teaching, for research, and for building learning tools, and a study of 74,000 educator conversations shows how they do it. Anyone looking for evidence about faculty use of Claude can read that research on Claude Academy, where it is titled "Anthropic Education Report: How educators use Claude".